Both the bucket name and the region must match exactly for Zoom Video SDK to find the Amazon S3 bucket where it saves cloud recordings, so those are the two values to verify when the bucket cannot be located. A mistake in either one produces the "Bucket not found" issue in Bring Your Own Storage (BYOS), as described in the BYOS guide of the partner-built Zoom plugin within Anthropic's knowledge-work-plugins repository.